**Comparison: two offensive options against a cease-and-desist sender**

The cease-desist skill in the ip-legal plugin of Anthropic's claude-for-legal repository lists six responses to an incoming letter: A comply quickly, B negotiate, C respond firmly (reject), D ignore (and preserve), E pre-empt, and F file against the sender's rights. Claude is told to put 4-5 of them before the user with tradeoffs and recommend one in two specific sentences of rationale. E and F both take the matter to a formal proceeding.

| | Option E | Option F |
|---|---|---|
| Action | Declaratory judgment action or cancellation | Cancel the sender's mark at the TTAB or invalidate their copyright registration |
| Fits when | The recipient faces real business uncertainty, the claim is weak and its own forum helps | The rights themselves are vulnerable |
| Tradeoff | A lawsuit now exists; budget and leadership sign-off are required | Slow, expensive, public and separate from the dispute |
| Next step | Escalate to outside counsel; do not draft | Escalate to outside counsel |

The questions behind both are raised in step 2 of receive mode, a structured read of the assertion that is not a legal opinion. Its forum heading asks where the sender would sue and whether a declaratory judgment opportunity exists. Its rights-validity heading checks asserted registrations in USPTO TSDR, EUIPO eSearch and Copyright Office records, flags those that look dormant or not in force, and judges common-law claims by the evidence actually cited. Step 2 also covers timing and the plausibility of confusion, similarity or infringement.

Overbreadth is the remaining heading. A sender who demands more than the conduct warrants, for instance all sales when only one channel touched the right, weakens its own leverage and strengthens a §43(a)(1)(B) or unclean-hands counter.